Closing a laptop does not have to stop automated Claude Code work. When a job must continue while the machine is shut, it needs to run somewhere else, and two places are possible: Anthropic-managed cloud infrastructure, or the organization's own self-hosted environment if the job is routed to it. The research preview feature that executes saved Claude Code configurations this way is the cloud scheduled task, which used to be called a routine.